Dmitri, a lab technician, wants to practice making figures with Claude but has no dataset of his own ready. He would like public data with several numeric columns to play with.

The visualization lesson (lesson 33) of AI Fluency for Scientists, a beta course on Claude Academy, offers three open datasets to choose from. One is a spreadsheet file listing every confirmed planet outside our solar system, with size, mass, orbit and distance. It comes from the NASA Exoplanet Archive, which is operated by Caltech.

Dmitri downloads the file, saving the page as a file if it opens as text in his browser, and attaches it to his course chat in Claude. If he ever publishes from this data, he should credit the NASA Exoplanet Archive.